An audience described in plain English, such as users inactive for 90 days, can be turned into a Customer.io segment by Claude. Claude can likewise look at customer profiles and attributes and change them, and it can construct or revise broadcasts, newsletters, and automations, which are also known as campaigns. These abilities come from the Customer.io connector in the Claude marketplace.